**Tidying a cluster after an MCP tunnel repair: which Secret goes?**

An operator cleaning up after setup passes on a Claude Enterprise MCP tunnel should remove the stored setup token and leave alone whatever may store the tunnel's certificate authority (CA). Setup keeps a CA that is already on the tunnel, so its storage has to survive. On Docker Compose that storage is the `data/` directory, and on Helm and Argo CD it's the `mcp-tunnel` Secret. The one to delete on Helm is `tunnel-setup`. Release 3.0.0 is the minimum for applying this to research preview tunnels.